Connectors that were waiting on a review request don't stay pending when a change to their OAuth app starts a review of the app. The open request is canceled, and the status of the connectors it covered moves back. In the Claude Console you then see them as either **Test link only** or **Not approved**. This behavior belongs to sign-up from your connector, a beta feature in which Claude's dialog box offers **Continue with Claude** to people adding your connector.